**The `metadata` object of an OCSF event built from a Security posture activity**

When a pipeline converts a Security posture activity from Anthropic's Compliance API into the Open Cybersecurity Schema Framework (OCSF), an open schema for security events, the `metadata` object records where the event came from. Its attributes answer four questions.

*Which schema?* The mapping is written for OCSF 1.6.0, and `metadata.version` always holds `1.6.0`. A team that validates against some other release has to compare each mapped attribute with that release.

*Which product and event?* `metadata.product.vendor_name` is the constant `Anthropic`, and `metadata.product.name` is the constant `Compliance API`. The activity's `type`, such as `org_security_control_attestation_updated`, appears without change in `metadata.event_code`. Its `id` appears without change in `metadata.uid`. That last placement depends on the version: OCSF 1.7.0 uses `metadata.uid` for the identifier of the OCSF event itself and keeps the originating system's identifier in `metadata.original_event_uid`.

*Which organization?* `metadata.tenant_uid` receives `organization_uuid`. The activity's second identifier, `organization_id`, has no place in `metadata` and is written to `unmapped.organization_id`.

*When?* Two of the event's three timestamps live here. `metadata.original_time` preserves the `created_at` string exactly, and `metadata.logged_time` is the moment you stored the activity (`stored_at`), in milliseconds since the Unix epoch. The third, `time`, sits at the top level: it is the RFC 3339 `created_at` value converted to epoch milliseconds and truncated to a whole number.

```json
{
  "time": 1794495872517,
  "metadata": {
    "version": "1.6.0",
    "uid": "activity_01Kp5RvNd8Wc3TgMy6BxQf4Z",
    "event_code": "org_security_control_attestation_updated",
    "original_time": "2026-11-12T15:04:32.517208Z",
    "logged_time": 1794495910000,
    "tenant_uid": "91012d09-e48b-438e-a489-1bebfd8fa6f9",
    "product": { "vendor_name": "Anthropic", "name": "Compliance API" }
  }
}
```

This excerpt shows only the attributes discussed above.